Claude Academy's advice on scaling a volunteer program with Claude is to build incrementally. An organization starts with the core infrastructure for its current volunteer roles and numbers. As the program expands, it asks Claude to "add materials for [new role]" or to "expand the tracking system to include [new metric]". With Claude maintaining consistency, this approach is faster than creating everything at once or hiring consultants for each expansion phase.